The biostatistician and the steering committee are two roles in the Section 10.5 guidance of Anthropic's clinical-trial-protocol skill. The biostatistician writes the statistical analysis plan (SAP), reviews and validates the sample size, generates the randomization schedule, performs analyses including interim analyses if planned, prepares statistical sections and supports regulatory submissions. The steering committee, if applicable, brings together the Principal Investigator (PI), sponsor, key opinion leaders (KOLs) and biostatistician, and it handles protocol design and amendments, study oversight, and publication and authorship decisions.